A second-shift supervisor finds three cracked housings in a tote with no lot tag. He wants to know how many other parts to pull, and the inspection data that he can export ends the day before the run.

Claude for Manufacturing's `ncr-writeup` skill, which writes nonconformance reports (NCRs), has a rule for each gap. Where traceability is incomplete and no lot was recorded, it widens the suspect scope, meaning the quantity of parts treated as possibly bad, and it states why the scope had to widen. Where the inspection export is stale or does not cover the run, it says so at the top of the report. The skill gives its reason directly: a containment scope computed from data that stops before the event "is wrong in the dangerous direction."